**If I follow Anthropic's Helm steps for the Claude Enterprise MCP tunnel exactly, does that mean the deployment already satisfies my company's security standards?**

Following them doesn't establish that. The chart steps produce a reference deployment of the tunnel stack, the tunnel client and proxy that run in your Kubernetes cluster. Adapting it to your organization's security requirements is your responsibility. The setup includes points where you make such decisions. You can render the chart with `helm template` and review `rendered.yaml` before installing. You can limit the addresses that the proxy reaches with an `allowed_ips` list under `upstream`. You should also confirm that your cluster's network plugin enforces the chart's NetworkPolicy, because the proxy doesn't authenticate its caller.